Invoice-chase, a skill in Anthropic's Small Business plugin, describes what several connected systems contribute to its accounts-receivable (AR) picture. NetSuite provides AR aging via reports and SuiteQL. QuickBooks provides an AR aging report with invoice dates, due dates and days outstanding. Xero returns aged receivables by contact, with invoice detail, through `get_aged_receivables`. PayPal supplies invoices and settlement timing. Stripe supplies overdue invoices and failed subscription charges, and the skill pulls from Stripe whenever it is connected.